**What temperature should I pick for Claude Fable 5.2?**

*I write fiction tools and normally tune `temperature` and `top_p` for every new model. What are good starting values?*

Don't send them at all. For requests to `claude-fable-5-2` and `claude-mythos-5-2`, omit the three sampling parameters: `temperature`, `top_p`, and `top_k`. Certain values of these parameters cause a 400 error, and leaving them out avoids that failure. The guidance matches Claude Fable 5.1, so code that already omits them for that model needs no change here. If your request code was written for a different Claude model, check it for default sampling values that get added to every call, and remove them for Claude Fable 5.2 and Claude Mythos 5.2.